Structured outputs, a stable Claude Platform feature, makes a response follow a JSON schema that accompanies the request. Seven Fable and Mythos models support it.

- Fable: `claude-fable-5-2`, `claude-fable-5-1`, `claude-fable-5`
- Mythos: `claude-mythos-5-2`, `claude-mythos-5-1`, `claude-mythos-5`, `claude-mythos-preview`

Both families share the 5-2, 5-1 and 5 versions, and the Mythos list additionally includes the preview model.